A retail group runs three exporters against Claude's Compliance API: one for activities, one for chats and one for session transcripts. When they run together, 429 Too Many Requests errors appear. An engineer proposes giving each exporter its own key under a different linked organization.

Extra keys won't add capacity. Compliance API requests are limited to 600 per minute for each parent organization, and that budget is shared across every key, every linked organization and every `/v1/compliance/*` endpoint. All three exporters draw on the same 600.

The transcript exporter has one more limit to respect. The remote session endpoints carry a second request budget on top of the shared one, while the local session endpoints do not.

The engineer instead paces the exporters so that their combined rate stays within 600 per minute, and reads the Activity Feed with `limit=5000`, the largest page, to use fewer requests.